A quality assurance tester has checked out a colleague's branch and would like an actual executable file made from it. She also needs to know where that file will appear once it has been created.

The branch belongs to anthropics/anthropic-cli, the GitHub repository of `ant`, the official Claude Platform CLI. Its contributing guide names a script for producing a standalone binary:

```sh
$ ./scripts/build
```

Running `./scripts/build` places a binary named `ant` in the repository root, which is the top-level folder of her checkout. The guide presents this as the alternative to `scripts/run`, the script that builds and runs the CLI from source code. Since the tester wants a standalone executable, `./scripts/build` is the script that fits.